**Which ID goes first in Claude Tag bundle domain and target calls?**

*Every URL for Claude Tag bundle domains and targets has {bundle_id} in it, so I've been passing the bundle's ID first everywhere in the Anthropic TypeScript SDK. Is that right?*

Only for `create` and `list`. In the beta `bundles.domains` and `bundles.targets` namespaces, those two take `bundleID` as the first positional argument. Methods that act on a single item take `domainID` or `targetID` first, although their paths also contain {bundle_id}. Those methods are `retrieve`, `delete` and, for domains only, `update`. With `client` as the SDK client and `params` as each call's request parameters:

```ts
await client.beta.organization.claudeTag.bundles.domains.list(bundleID, { ...params });
await client.beta.organization.claudeTag.bundles.domains.update(domainID, { ...params });
await client.beta.organization.claudeTag.bundles.targets.create(bundleID, { ...params });
await client.beta.organization.claudeTag.bundles.targets.delete(targetID, { ...params });
```